Dictation in Claude for iOS and Android produces an audio recording that Anthropic, by default, deletes after converting the speech to text. The prompt itself is kept: it is saved as text in the user's chat history. Users on the Free, Pro, Max, and Ultra plans can choose to share their recordings with Anthropic instead of relying on that default.